Before the spring sale, an auction house submits all its lot descriptions to the Claude API in one batch. The results list no errors, but when the catalog is laid out, several lots have no text.

Those lots may have been refused. A batch request that Claude declines still gets the result type `succeeded`, so a filter that looks for failed results passes right over it. The result type alone can't show whether an answer exists.

To find the gaps, the developer goes through each `succeeded` result and checks its `stop_reason`. A value of `refusal` marks a declined request. The developer then collects those requests and resends them, leaving alone the lots that already have descriptions.